**Empty response, discarded. Last user message is about something else entirely. Where does the new result for my slow call go?**

Straight into that last `user` message. With async tools on the Claude Messages API, a response that you omit from `messages` leaves your previous `user` message at the end, so new results go there.

The limit is one result per call in a message. Since this message has nothing for your call, there's no conflict: add the new `tool_result` block. That holds whether the result still has `status: "running"` or is final. Replacing or merging only comes up when the message already contains a result for the same call. Leave the message's other blocks as they are.